**I'm a Claude Admin on our Google Cloud project, so I can do the whole Anthropic managed account setup alone, right?**

Not necessarily. Account setup for Claude Models on Google Cloud (Anthropic managed) has three requirements:

- Permission to purchase in Google Cloud Marketplace, held on your billing account
- Permission to enable services on the project
- An IAM role that lets you open the Claude Console, Anthropic's web console at `platform.claude.com`

Claude Admin (`roles/claude.admin`) on the project covers the third item. It's the only one of the three predefined roles that opens the Claude Console, which you do in the last setup step. Check the other two permissions separately before you begin, and note that the purchase permission sits on the billing account while the service permission sits on the project.